**Q: After the comprehensive scan in the productivity plugin's `/start`, how do I review what Claude found?**

A: The `start` skill in Anthropic's productivity plugin has Claude build a braindump of the people, projects and terms found in the optional scan of chat, email, documents and calendar, and then present the findings grouped by confidence. There are three groups, each handled differently:

- **Ready to add** holds high-confidence items, which Claude offers to add directly.
- **Needs clarification** holds items that Claude asks the user about.
- **Low frequency / unclear** holds items that Claude notes for later.

What is gathered in the scan, along with the terms decoded from the task list, feeds the next step, in which Claude writes `CLAUDE.md` and the `memory/` directory.